Rafael maintains a research agent whose long turns get paused, and he has begun writing code to fish the token out of each paused reply and send it back. His agent uses the Anthropic Python SDK's tool runner, `client.beta.messages.tool_runner()`, which loops over API calls and runs `@beta_tool` functions. With `resumption` enabled, a beta feature, the runner does that work already. When a message has the stop reason `pause_turn`, it sends that pause's token; when there is no token, it disables `resumption`.

One more beta behavior affects his logs. With the `resumption-2026-10-08` beta, the runner does not run the tool calls that come before a `fallback` block. If Rafael sees a tool call ahead of a `fallback` block and no matching execution of his function, the runner skipped that call by design.